Every customer holding their own safety data bucket and key, with no eligibility work done by the company that serves them Claude, describes one particular arrangement. Normally, where eligibility is required, that company checks each customer and marks their user profile, an API record identifying their requests, as eligible. Here it does neither. The arrangement applies if Anthropic has informed the company that its customers apply directly for Enterprise Frontier Safeguards (EFS), whose use for customer traffic is in beta.